Moving a cycling club's race results to a new database, the developer tells the agent to drop the old tables only after the row counts match, and considers that sentence his safety net. With Claude Managed Agents (beta) and the `auto` permission policy, where the server evaluates each call before it runs, the net has a hole. The condition sits in a `user.message` event, but the evidence that it has been met can come from a tool result. Should the counting script wrongly report a match, that false result can lead the server to allow the destructive call, and no person reviews a call that `auto` allows.

Requiring approval on the tool that does the dropping closes the gap. In the agent toolset's `configs` array, this entry makes every shell command wait:

```json
{"name": "bash", "permission_policy": {"type": "always_ask"}}
```